**Q: I'm new to contributing to Anthropic's TypeScript SDK. My helper can fail in a way that callers might want to handle on its own. How should I represent that failure?**

Give it something the caller can match on. CLAUDE.md, the contributor guide in the anthropics/anthropic-sdk-typescript repository, sets this rule for every client library: a failure a caller may want to handle separately has a type or value they can match on, following the SDK's existing error design. Check the existing error types first, because the guide says to reuse them before adding one. A family of related failures can have its own type. When your error wraps another error, keep the original as the cause.